A conversation with Claude Sonnet 5.5 may open with simple questions and later reach a hard one that deserves more tokens. Changing the top-level effort value on the next Messages API request can invalidate all or part of the prompt cache. On supported platforms there is a route that keeps the cache: a per-message `output_config` carrying the new effort level. Varying effort turn by turn this way needs adaptive thinking. The `between_tools` thinking type, which skips up-front thinking, rejects a changed level with a 400 error.